Three kinds of JWT trouble have their own codes when `onAuthenticationReturn()` reports a failure in the Zoom Meeting SDK for Windows, per the Zoom plugin in Anthropic's knowledge-work-plugins repository. An empty token or app secret gives 1, `AUTHRET_KEYORSECRETEMPTY`. A bad format or signature, which calls for a new token and a check of the app credentials, gives 2, `AUTHRET_JWTTOKENWRONG`. An expired token, fixed by generating one with a fresh timestamp, gives 3, `AUTHRET_OVERTIME`. Successful authentication returns 0, `AUTHRET_SUCCESS`.